Removing thinking from kept turns and sending `"drop_block"` are the two fixes the Claude API offers after your own code summarizes or truncates a conversation on a model with preserved thinking, such as `claude-opus-5-6`. Either one deals with thinking that fails the prefix check because the messages before it are gone. The model still reads the kept turn without its thinking. Choosing `"drop_block"` involves the `thinking.block_binding` setting and the `thinking-binding-controls-2026-08-01` beta.